The release checklist for a stargazing app on visionOS 27 has a line that reads "note any pre-release dependencies." The app answers questions about the night sky with Claude through Claude for Foundation Models, the Swift package that makes Claude a server-side model in Apple's Foundation Models framework, and the developer needs to know what to write.

The entry should say beta. The integration runs on the Messages API of the Claude API, and its status is beta on every model, with no exceptions. Switching from `claude-sonnet-5` to `claude-haiku-4-5-20251001` or `claude-opus-4-8` leaves that status the same.

The checklist can record two related points. The package targets the server-side language model API that Apple introduced in the OS 27 betas, and APIs might change during the beta. Building with it takes Xcode 27, which is also in beta.